Teachers at a tutoring company create worksheets in chats, and a developer is building a shared library of them. The downloader inspects each identifier's prefix to guess where to send it, and some guesses end in a 400.

No guessing is needed for these files. The Compliance API lists them in a chat message's `generated_files` array, and the generated-file endpoints (`/v1/compliance/apps/chats/generated-files/*`) accept every ID in that array, whether it has the `claude_gen_file_...` form or the `claude_file_...` form. To get content or metadata, the downloader sends all of those IDs there.

An ID in a form these endpoints do not accept returns a 400 `invalid_request_error`. Passing a chat's ID by mistake, for instance, produces:

```text
Invalid claude_gen_file_id format: 'claude_chat_01H5CWunD7RpVJ5bHa8RCkja'
```

The separate file endpoints (`/v1/compliance/apps/chats/files/*`) are the wrong default for this array, because they reject `claude_gen_file_...` IDs.